A procurement lawyer negotiates AI contracts and needs to write down, term by term, what the company asks for, what it can live with, and what it refuses.

The Vendor AI governance section of the practice profile in Anthropic's `ai-governance-legal` plugin (claude-for-legal repository) is built for this. The cold-start-interview skill fills in a table with these columns:

```markdown
| Term | Our standard | Acceptable fallback | Never |
```

Six terms make up the rows: data use, auditability, liability for AI outputs, incident notification, human review rights and model change notification. The template's placeholder for data use, for instance, shows "No training on our data without opt-in" as a sample standard and "Unrestricted training on our inputs" as a sample Never. After the table, an entry titled "The one thing" names the single vendor AI term that is an automatic no.